Orders arrive in bursts at a print shop, and its file-preflight agent's Python receiver needs a loop that works through the waiting jobs each time it is woken.

Claude Managed Agents (beta on the Claude API and Claude Platform on AWS) provides a queue poller in the Python SDK. A webhook handler for a self-hosted worker runs it after `session.status_run_started` arrives, using an `anthropic.AsyncAnthropic` client authenticated with the environment key:

```python
async for work in client.beta.environments.work.poller(
    environment_id=environment_id,
    environment_key=environment_key,
    block_ms=None,
    reclaim_older_than_ms=2000,
    drain=True,
    auto_stop=False,
):
    await client.beta.environments.work.worker(workdir="/workspace").handle_item(
        work_id=work.id,
        environment_id=environment_id,
        session_id=work.data.id,
        environment_key=environment_key,
        work_secret=work.secret,
    )
```

Each `work` is a claimed work item. `handle_item()` downloads skills, runs tool calls, posts results, and returns. The session ID comes from `work.data.id`, and `work.secret` lets the worker mount the session's memory stores. `/workspace` must exist and be writable first.